An accessibility checker crawls a university's websites, one department at a time. Its main agent can start helper agents, but the developer's loop launches one, waits for it to finish, and only then continues. A full pass takes most of an afternoon.

The helpers are subagents, the agent directing them is the orchestrator, and Claude Fable 5 dispatches subagents in parallel more readily than prior models. Three practices follow for a harness built on it. Use subagents frequently. Give explicit guidance on when delegation is appropriate. Prefer asynchronous communication between orchestrator and subagents to blocking until each one returns.

For the checker, each department's site is an independent subtask, so the prompt can say that those audits are suitable for delegation. The loop then changes so that the Claude Fable 5 orchestrator carries on with its own work, such as assembling finished results, while the audits run.